**Do proxy, firewall, and DNS filtering cover Claude's browsing?**

An organization's proxy, firewall, and DNS filtering apply when pages open inside Claude Desktop on third-party (3P). The reason is where the traffic starts: page requests come straight from the user's device, so they meet the network's controls. This is how the built-in browser works, the **Browser** pane that tasks and Code sessions display once an admin has turned it on.